A `custom` tool in Claude Managed Agents (beta `managed-agents-2026-04-01`) is a tool that your own code runs. Over raw HTTP it is one object in the `tools` array of `POST /v1/agents`, with five fields: `type`, `name`, `description`, `input_schema` (a JSON Schema for the arguments) and a `permission_policy` of its own.

```json
{
  "type": "custom",
  "name": "run_linter",
  "description": "Run the project linter on a file",
  "input_schema": {
    "type": "object",
    "properties": {
      "file_path": { "type": "string", "description": "Path to lint" }
    },
    "required": ["file_path"]
  },
  "permission_policy": { "type": "auto" }
}
```

With the `auto` policy a call can pause until you approve it. Answer `deny` on unattended runs, and never answer `allow` to every paused call.